Claude Fable 5.2, Claude Fable 5.1 and Claude Fable 5 are all listed for mid-conversation system messages on Claude Platform on AWS, Claude Models on Google Cloud (Google managed), Microsoft Foundry (hosted on Anthropic) and Amazon Bedrock (bedrock-runtime), where the feature requires InvokeModel instead of Converse. The feature lets a developer append a `role: "system"` message to `messages` in the Messages API when a new instruction becomes relevant. None of the three Fable versions appears in the list for Microsoft Foundry (hosted on Azure).